During a retrospective chart review, a medical auditor sees E11.65 on one record and 0DTJ4ZZ on another. She already has the codes in full and only needs to read what each one officially describes. The `lookup_code` tool of Claude's ICD-10 connector is made for the case where the exact code is known. Given a specific code, it retrieves the complete details: the short description, the long description, and the HIPAA transaction validity status. It works for an ICD-10-CM diagnosis code such as "E11.65" and for an ICD-10-PCS procedure code such as "0DTJ4ZZ". She asks Claude to look up each code and compares the returned descriptions with the chart. If she had only a disease name or the first few characters of a code, `search_codes` would be the tool that fits.